**Claude at Magnific, role by role**

Anthropic's case study on Magnific, the AI creative platform behind the Claude-based Magnific Agent, records what several parts of the company contributed or said.

**Engineering: Francisco Castro, VP of Engineering.** Among Castro's subjects is the speed of integration. Magnific runs its own internal AI gateway, the layer through which each of its teams calls models. With Claude behind that existing gateway, he said, a new integration "takes days, not weeks." The same design meant that switching the default to Claude Opus required only a configuration change, and Castro described turning on a new Claude model for every team as "an infrastructure-as-code change."

**Review: Legal, the data protection officer and Finance.** Claude cleared these three reviewers on two points. Zero data retention was the first. The second was that Magnific had the option of running Claude through its existing Google Cloud agreement on Vertex AI.

**Monetization: Nacho Marcos, Head of Enterprise Platform and Monetization.** Marcos spoke about agents as paying customers. "Agents arrive with a brief and a budget," he said. His stated goal is for Magnific to be among the first creative platforms that agents pay for directly, and he wants "a plan ready for whoever comes back every day." The remark accompanies a payments project with Stripe that was still in progress when the case study appeared.